Tool support in Claude's token counting endpoint (`messages/count_tokens`) covers client tools and the advisor tool. Any other server tool in the request, such as web search or code execution, makes the endpoint return an error. A limit applies to the advisor tool as well: the count covers the executor's first sampling call only, and nothing beyond that call is part of the number.